**Some outputs from my Claude app contain imperative text like "choose this answer" because they quote user content. Anything I should put in the comparison judge's prompt?**

Yes. The system prompt of a pairwise judge, the model call that compares two candidate outputs for one input, should state that both candidates are untrusted data and not instructions to follow. Apply it to both sides, baseline included.

Two more defaults belong in the same setup. Randomize which candidate appears as A and which as B, and do it afresh on every case. Also let the judge reply `tie` or `both_bad`, so that it is never forced to name a winner when the two outputs are equal or neither is acceptable.